**Setup is finished and I want a smoke test. What should I run in Python against Claude Models on Google Cloud (Anthropic managed)?**

With the `roles/claude.user` role granted, Application Default Credentials working, and `ANTHROPIC_GOOGLE_CLOUD_PROJECT` and `ANTHROPIC_GOOGLE_CLOUD_WORKSPACE_ID` exported, send one short message through the beta `AnthropicGoogleCloud` client:

```python
from anthropic import AnthropicGoogleCloud

client = AnthropicGoogleCloud()

message = client.messages.create(
    model="claude-opus-5-6",
    max_tokens=1024,
    messages=[{"role": "user", "content": "Hello, Claude"}],
)
print(message)
```

The request names the model, caps output with `max_tokens`, and supplies a single user turn. One condition applies before you run it: the call goes to Claude Opus 5.6, so customers who have a zero data retention (ZDR) arrangement should confirm that the arrangement applies to Claude Opus 5.6 first.